Server tools and the MCP connector mark the edge of what Claude's token counting endpoint (`messages/count_tokens`) handles. Web search, web fetch, code execution, tool search and every other server tool apart from the advisor tool cause the endpoint to answer with `invalid_request_error`, and so does the MCP connector, although the Messages API accepts all of them. For such requests, the token figures come from the Messages API itself: its response includes a `usage` object reporting the tokens used.